**"Check that a cost is a cost"**

"Check that a cost is a cost" is an instruction to Claude in the `onboarding` skill of Claude for Manufacturing. It applies to ERP cost fields. If such a field equals the latest sales order price on every item, it holds a price, and quoting from it gives zero margin. Claude is told to say so and not to record the field as a cost basis. A related rule covers blank fields: one that is empty on every item is recorded as empty, not as missing.